The AI Governance Practice Profile is the Markdown document that the cold-start-interview skill of the `ai-governance-legal` plugin, in Anthropic's claude-for-legal repository, writes after interviewing a team. Its template has seven sections, in this order: Company profile, Use case registry, Impact assessment house style, Vendor AI governance, AI policy commitments, Governance team and escalation, and Seed documents. The plugin's other skills read the completed profile so that they work from the same understanding of the team.